**The `input_type` argument: one value for the corpus, another for the search text**

In the `voyageai` Python package, `input_type` states the role of the text passed to `embed()`. Corpus text takes `"document"` and the search query takes `"query"`:

```python
import voyageai

vo = voyageai.Client()
documents = ["Rivers provide water and habitat.", "Plants convert light into glucose."]
query = "What do rivers provide?"

doc_embds = vo.embed(documents, model="voyage-4", input_type="document").embeddings
query_embd = vo.embed([query], model="voyage-4", input_type="query").embeddings[0]
```

Both calls use `voyage-4`. The single query is wrapped in a list, and `[0]` takes the first vector from the returned embeddings. The document call keeps the full list of vectors.